Some requests in a call-center coaching tool fail outright during a Claude trial, while others succeed but seem to disregard a setting. The tool uses an official OpenAI SDK, uploads call recordings, and turns up `reasoning_effort` for long calls.

The Claude API's OpenAI SDK compatibility layer treats unsupported things in two ways. Audio and file inputs are not supported, and a request containing an `input_audio` or `file` content part returns a 400 error. That accounts for the failed uploads, and those parts must be removed from the messages.

Other items are dropped quietly. `reasoning_effort` is ignored, the `strict` parameter for function calling is ignored, and most other unsupported fields are ignored without an error. A successful response is therefore no proof that a field took effect, so the developer checks each field the tool sends against the layer's supported request fields.